Staff at an operations manager's company have had AI assistants for a while, yet little about the work has changed, and she asks whether other companies went through the same stage. League, a healthcare company profiled in Anthropic's Claude Enterprise case study, did. Before its company-wide Claude rollout, every new tool at League had to clear a high compliance bar before touching real work, because League builds for organizations that answer to regulators. That kept AI adoption cautious even as employees gained access to assistants, and security reviews backed up about three weeks. Signy Roland, League's AVP of AI Transformation, said: "We had those tools, and it was creating tiny little pockets of efficiency for people in their day-to-day. But it wasn't transformational by any means."